Settings > Usage in a Claude account (claude.ai/settings/usage) is where usage credits are enabled on a Pro, Max, or Ultra plan. Usage credits allow pay-as-you-go use after the plan's included limits are reached. On that page, locate the Usage credits section and click its toggle. Then set up a payment method if one isn't already configured, and configure spending preferences.